Settings in a law clinic's configuration can contradict each other. A practice area might be switched on while jurisdiction rules are not configured, or a note might describe supervision as informal while the formal review queue is enabled. Claude is instructed to point out such conflicts when an edit would create them, and to handle a single change at a time instead of repeating the entire cold-start interview. Both rules are guardrails of the customize skill in the legal-clinic plugin, part of Anthropic's anthropics/claude-for-legal repository.